Selecting an option in a fillable PDF means setting the field to the value that selects it, and the research-agent pdf skill in anthropics/claude-agent-sdk-demos records those values per field type. Multiple choice fields list them in `choice_options`, each with a `value` and the `text` shown for it. Radio groups list them in `radio_options`, each with a `value` plus a `rect` for that button's bounding box. Checkboxes carry two properties, `checked_value` and `unchecked_value`. All of these appear in the JSON file generated by `extract_form_field_info.py`.